An operations developer runs an overnight script that starts background jobs on a Model Context Protocol (MCP) server. At 3 a.m. one job stops to ask which warehouse it should count, and nobody is awake to reply. He wonders whether the script has to make up an answer.

It does not. Multi Round-Trip Requests (MCP proposal SEP-2322, Final, created 2026-02-03) describes a persistent workflow built on Tasks, where a task that needs information shows the state `input_required`. The client MUST still call `tasks/result` to get the input requests, and it SHOULD normally answer them with `tasks/input_response`. However, a client MAY choose not to fulfill those requests, and in that case it can cancel the task. His script can read the question and cancel the job.

Since the proposal preserves the design as accepted, he checks the current MCP specification for the binding rules.